**Beginner question: why does everyone say to measure Claude API spend rather than estimate it, and can I?**

Measuring gives real numbers and uses up nothing in tokens: requests to the Usage and Cost Analytics API read reports and never call a model. That makes it the preferred way to profile where your tokens go. Whether you can depends on access. The API needs a credential, and which kind depends on your organization type and the platform you're on. Individual accounts have no such credential. Without one, fall back to reading your request-building code and estimating from things like system prompt size, tool schemas, loop depth and `max_tokens`.